**Code review: result handling in a TypeScript MCP client**

The patch below adds support for Multi Round-Trip Requests, defined in Model Context Protocol proposal SEP-2322 (created 2026-02-03, status Final; check the current MCP specification for later changes). Under that design a server may answer a call with an `InputRequiredResult`, which can hold `inputRequests` for the client to fulfil and a `requestState` string for the retry.

```typescript
let sharedState: string | undefined; // copied into every outgoing request

function handle(result: Result) {
  if (result.resultType === undefined) throw new Error("bad result");
  if (result.resultType === "input_required") {
    const state = (result as InputRequiredResult).requestState;
    if (state) sharedState = JSON.stringify(JSON.parse(state));
    return "needs-input";
  }
  return "done";
}
```

**Comment 1: the throw is wrong.** Parsing `resultType` is right, since responses to methods like `tools/call` now come in more than one shape. A missing field is not an error, though. The client should fall back to `"complete"` so that it stays backwards compatible.

**Comment 2: the final `return` accepts too much.** Any unknown string is treated as a finished call. Extensions MAY define more `ResultType` values, but the supported set MUST be built from the core protocol's values plus those of supported extensions advertised via capabilities. For a value outside that set, the client SHOULD report an invalid protocol response.

**Comment 3: remove `JSON.parse`.** The client must not interpret `requestState` in any way. It is opaque, and the job here is to return the same string to the server, which relies on that echo to stay stateless.

**Comment 4: `sharedState` has the wrong scope.** Both `requestState` and `inputRequests` apply only to the next retry of the request that produced them. A tool list or a second tool call running in parallel does not use them, so keep the state with the pending call.